Prospect statements, client emails, CRM notes and testimonials all originate with third parties, and Anthropic's README for its advisor plugin says to treat them as untrusted. Every extracting agent carries that rule in its instructions. So do `post-meeting`, which turns a meeting artifact or transcript into a CRM note and action items, and `compliance`, which pre-checks client-facing material; their main-conversation input is instruction-shaped in its own right. These agents and skills belong to Claude for Financial Advisors.